**We started with Zoom's UI Toolkit and now our designers want a fully custom look. If we move to the raw Video SDK, do we have to redo the backend and token setup too?**

No, that part carries over. The Zoom plugin's pre-built video UI guide says that when you migrate from the Zoom Video SDK UI Toolkit to the raw Zoom Video SDK, you keep your existing JWT generation, meaning the server code that creates session tokens, and you use the same session/token architecture. What changes is the interface: the UI Toolkit is replaced with your own custom UI. For the migration guide itself, it points to the zoom-video-sdk skill.